**Which attachments survive a move from cloud to self-hosted sandboxes?**

Before pointing a Claude Managed Agents (beta) session or scheduled deployment at an environment you host yourself, check what it attaches. Repositories attached as `github_repository` resources and files attached as `file` resources cause the request to be rejected with status 400. To deliver input files, stage them for the session instead. The one resource type that such an environment accepts, for sessions and scheduled deployments equally, is `memory_store`.